**Q: Once a lab is accepted into the Claude Team plan for scientists, the free seats are permanent, aren't they?**

No, the price is time-limited. On Anthropic's Claude Team plan for scientists, Standard seats are free and Premium seats are $15 per month, but these are promotional prices for verified research groups, available for 12 months from when the group signs up. Other conditions apply as well. The promotion is offered to a limited number of groups and is not guaranteed, and final pricing is confirmed only after verification at sign up. For comparison, Anthropic lists the regular prices as $20/month for Standard and $100/month for Premium.